Two researchers share a project. Over SSH to a Linux workstation, Amara types directly into a script from the Code tab of Claude Desktop. Ben, connected over SSH to a Mac, can only read files and asks why.

The file pane, the Code tab's built-in file editor, depends on the session type. In SSH sessions on a Linux machine and in WSL sessions, it can edit most text files, provided Claude Desktop is v19.28495.1 or later. Amara meets those conditions.

Ben falls under a view-only case. These cases include cloud sessions, SSH sessions on a macOS or Windows machine, and SSH or WSL sessions that use a third-party provider. Amara's Linux session would therefore be view-only too with a third-party provider. Whenever the pane is view-only, the remedy is to ask Claude to edit the file.